**Which MCP gateways does the extension matrix track?**

A team looking for a platform to manage or route traffic between its Model Context Protocol (MCP) clients and servers will find four such products in the MCP Extension Support Matrix, which tracks client support for official extensions. They are ToolHive, Kody, agentgateway and Archestra.AI, and they share the category named "Platforms and gateways." Because the community keeps this list, inaccuracies are corrected and new information is added through pull requests.